**Answers delivered through a tool**

Some agents give the model a tool for messaging the user. Claude Opus 5.6 can answer by calling that tool, and once your application returns the tool result, the next response might carry no text. The request has still succeeded, but code that assumes text always comes back has nothing to read. Add an existence check for the `text` block ahead of any access to it.